**Does spending stop dead the moment a session hits its budget during a workflow run? We're on self-hosted Claude Managed Agents.**

Not immediately. A workflow run, part of the dynamic workflows beta, is an agent-written script that starts many agents in the background. When the session reaches its budget, every agent that is running finishes the model request it is in the middle of. With many agents active, the total can come to several times a small budget, such as "500" (the amount is in cents, so $5).

The overrun shrinks when fewer agents work at once. Lower `workflows.max_live_threads_per_run` for each new run and `workflows.max_live_threads` for all of a session's runs in the settings file, then apply the change.